Three tool names, `get_service_info`, `get_type_info` and `make_api_request`, appear together under the "Tools" heading of one plugin page in the Claude marketplace. That page describes access to a commerce platform for work such as viewing transaction data, tracking inventory and processing payments. The plugin that these three tools belong to is Square, listed at claude.com/marketplace/plugins/square.